CloudWatch and CloudTrail both receive logs from Claude in Amazon Bedrock, the offering that serves Claude's Messages API on the `bedrock-mantle` endpoint. For activity logs, Anthropic recommends retention on at least a 30-day rolling basis. The purpose of keeping that history is to understand usage patterns and to investigate potential issues.